**Choosing the operation for an existing agent**

Once an agent exists in the Claude Managed Agents beta, three needs map to three operations. To change its configuration and get a new version, use Update; a request that changes nothing adds no version. To see every version the agent has had, use List versions. To freeze the agent and keep new sessions from referencing it, without stopping sessions already running, use Archive, which cannot be undone. The Python SDK methods are `client.beta.agents.update`, `client.beta.agents.versions.list` and `client.beta.agents.archive`.